A cloud administrator at a manufacturer sees unfamiliar roles in her AWS account after the company adopts a Claude-based maintenance-manual assistant. She wants to know who can actually step into them.

The Enterprise Frontier Safeguards (EFS) Amazon S3 setup on Claude Platform creates five IAM roles for retained data, named `anthropic-efs-<role_digest>-<role>`, where `<role>` is `ingest`, `read`, `maintenance`, `media-erasure` or `verify`. The digest is 20 characters that tie the names to one bucket.

Their trust policy allows `sts:AssumeRole` only when all of these hold:

- The caller's ARN matches Anthropic's `anthropic-storage-broker-*` roles.
- `aws:PrincipalOrgID` is Anthropic's AWS organization.
- `sts:ExternalId` equals the setup's external ID.
- `sts:SourceIdentity` is one of the values allowed for that role, such as `anthropic-efs-purge` for `media-erasure`.

A second statement allows those same callers `sts:SetSourceIdentity` for the same values, so a session names its purpose.